# Data shapes in an orchestration mode: what goes out and what comes back

Fan-out needs an input format for handing out work and an output format for collecting it. Anthropic's Python example of an orchestration mode for the Claude API, a session switch that delegates substantive tasks to parallel subagents, fixes both formats in tool definitions.

Three tools are declared. `Workflow` and `report_findings` are custom, so each has a `name`, a `description` and an `input_schema`. The third, `{"type": "bash_20250124", "name": "bash"}`, is defined by Anthropic and run locally, unsandboxed, by the application.

## Outbound

```python
"input_schema": {
    "type": "object",
    "properties": {
        "subtasks": {
            "type": "array",
            "items": {"type": "string"},
            "description": "Independent subtask prompts to run as parallel agents",
        }
    },
    "required": ["subtasks"],
}
```

The `Workflow` schema accepts plain strings and leaves their scope to the description. That text asks for one distinct concern, component or question per subtask instead of slicing by line or file section. It also ties the count to the request: more than about ten is rarely needed for a focused review of a module a few hundred lines long, while a broad audit of a large codebase can justify a higher number.

## Inbound

A subagent finishes with a single `report_findings` call, which ends its task. An illustrative input:

```json
{
  "summary": "Session expiry is checked on reads but skipped on writes. No other handler shares the gap.",
  "findings": [
    {
      "claim": "The write handler accepts expired sessions.",
      "evidence": "handlers.py line 88 has no expiry check",
      "severity": "high"
    }
  ]
}
```

Both `summary`, two or three sentences of synthesis, and `findings` are required. Within a finding, `claim`, `evidence` and `severity` are all required; severity takes `high`, `medium`, `low` or `info`.